Anthropic's commercial terms are the first item that Anthropic suggests lawyers check before using Claude for legal work. They come with a DPA and the no-training commitment: by default, customer content from Team and Enterprise plans, the Claude Platform, and the API is not used to train Anthropic's models. Anthropic calls being on these terms the baseline expectation for legal technology. The suggestion reflects Anthropic's own perspective as of June 2026 and is not legal advice.